Graham owns the Claude Enterprise account at a manufacturing firm and prefers that Claude not search employees' email for login codes. He checked the admin page, saw the option was already off, and marked the item as done.

One more step is needed. The **One-time sign-in codes** setting lets Claude find a code in a user's connected apps and offer it for approval. It is off by default on Enterprise plans, but on January 19, 2027, it turns on by default where it's available, unless an owner has chosen to keep it off. Seeing it off today does not count as that choice. Before January 18, Graham has to open **Organization settings > Capabilities**, find **One-time sign-in codes**, and click **Keep disabled**, even though the setting already displays as off.